**Log line says `"thinking.type.disabled" is not supported for this model`. Model is `claude-sonnet-5-6`. Meaning?**

Your Messages API request tried to turn thinking off, and Claude Sonnet 5.6 doesn't allow that. It answers with a 400 `invalid_request_error` whose full text includes the remedy:

```text
"thinking.type.disabled" is not supported for this model. Use "thinking.type.adaptive" and to minimize thinking, set "output_config.effort" to "low".
```

Swapping in `"between_tools"`, the thinking-off type used by Claude Sonnet 5.5, won't help. Claude Sonnet 5.6 rejects that value with the same 400 error, and the message then names `"thinking.type.between_tools"` as the unsupported type.

Do what the message says: send the type `"adaptive"`, which lets the model determine when and how much to think, and set effort to `"low"` if you want as little thinking as possible.